Hoping to keep two months of conversation history from a customer-support bot, a developer sets the transcript lifetime to 60 in Anthropic's bucket setup, and Terraform rejects the value.

The Enterprise Frontier Safeguards (EFS) bucket Terraform file limits `transcripts_expiry_days` to whole numbers from 1 to 28. Its default is 28, and the default should stay unless Anthropic provides a different number.

The variable reaches beyond transcripts. Review summaries, stored under `review-summaries/`, expire after the same count of days, or after `review_expiry_days` (the lifetime setting for review files) when that is shorter. Expiry is also not instant removal: the expired file first turns into a noncurrent S3 version. For a transcript that version expires 3 days later, and for a summary it lasts at most 3 days. The developer drops the override and plans around 28 days.